**Threshold compaction works with threads; on-demand compaction doesn't**

An agent running on a Claude message thread (beta) has one option for an API-written summary: compaction triggered when the conversation hits a token threshold. Compaction on demand is unavailable when a thread is in use. The threshold option is offered for threads on the Claude API, on Claude Platform on AWS and on Claude in Microsoft Foundry. It is requested through the `compact_20260112` edit, of which a thread takes a single form.